An editor plugin gives data scientists feedback on their Python scripts. Every time a team lead enables a stricter policy mid-session, the plugin rewrites its opening prompt, and the prompt cache misses for the whole conversation.

The Claude Messages API offers two homes for operator instructions. The top-level `system` field is still the right one for whatever holds from start to finish, such as "You are a code review assistant. Be concise." A mid-conversation system message, appended to `messages` after a `user` turn, suits a rule that only matters later or that must be added without invalidating the cached prefix:

```json
{
  "role": "system",
  "content": "From now on, every suggestion must include explicit type annotations."
}
```

The plugin keeps the reviewer persona fixed at the top and appends the typing rule when the policy is switched on. On a model that lacks the feature, the options are migrating to a supported model or using the top-level field.